Amara sells loose-leaf tea online and wants her next message to reach only part of her list. She can say in one sentence who those customers are, but stacking filter conditions in a menu has always defeated her.

With the Migma plugin for Claude, she can skip the filters. The user describes the people they want to reach, and Migma suggests segments with AI. A segment is a portion of the audience chosen to receive a particular email. Amara writes her sentence, looks at what Migma proposes, and picks from there. Migma's marketplace listing gives the reason for targeting: it says that relevant emails keep subscribers around, lift engagement and help every campaign convert.